**Q: We store our per-group Claude usage history keyed on the group's name. One row just came back with a null name. What should we be doing instead?**

Key on `rbac_group_id`. In responses from the Claude API's List User Activity endpoint (`GET /v1/organizations/analytics/users`, for Claude Enterprise organizations), `rbac_group_name` is the resolved display name of the RBAC group, supplied next to `rbac_group_id` when name resolution is available. It turns null in two cases: the group has been deleted, or its name could not be resolved. The tagged identifier (`rbac_group_...`), present when you group by `rbac_group_id`, stays the stable key either way. Use the name as a label for display and handle it being null or absent.